**Briefing: Costs, Claimed Benefits and Adoption Steps for Zoom Form Assistance**

**Subject.** The Form Completion Assistant is a use case in the partner-built Zoom plugin, published in the anthropics/knowledge-work-plugins repository. It proposes co-browsing through the Zoom Cobrowse SDK, in which a support agent sees a customer's form and gives real-time guidance while sensitive fields stay masked. All figures below are the use case's own estimates and claims.

**Estimated costs.** The Zoom SDK is put at about $0.05 per assistance minute. Development is estimated at 2–3 weeks of integration work, and each agent needs 4 hours of training.

**What the training covers.** Agents should learn which fields are masked and which are visible, how to use annotation tools effectively, when to suggest breaks on complex forms, and privacy compliance requirements.

**Claimed benefits.**
- Form abandonment goes from 35% to 8%.
- Time to complete goes from 15 minutes to 8 minutes, or 47% time saved.
- Submission errors fall by 75%.
- Customer satisfaction (CSAT) scores 4.7/5.

**Illustrative return.** For 1000 forms a month, the use case shows completions rising from 650 to 920. At an average value of $50 per conversion, the 270 additional conversions bring $13,500 a month. Subtracting about $500 a month in SDK cost leaves a net benefit of $13,000 a month.

**Next steps listed.**
1. Identify the application's high-abandon forms.
2. Review the privacy requirements for the industry.
3. Set up an auth server using JWT authentication.
4. Integrate the customer SDK.
5. Train support agents on co-browsing and privacy controls.
6. Measure results and iterate based on analytics.